**Minimal tool runner setup in Python, no compaction?**

Call `client.beta.messages.tool_runner` in the Anthropic Python SDK with `model`, `max_tokens`, `tools` and `messages`, and leave out `compaction_control`, the parameter for automatic history summarization. The tool runner is a beta API. `tools` is a list of functions decorated with `@beta_tool`, which passes each function's arguments and docstring to Claude as tool metadata. The Claude Cookbook compaction tutorial of November 24, 2025 builds its baseline this way and requires Python 3.11 or higher and SDK 0.74.1 or later.

```python
import anthropic
from anthropic import beta_tool

@beta_tool
def get_next_ticket() -> dict:
    """Retrieve the next unprocessed support ticket from the queue."""
    ...

client = anthropic.Anthropic()
MODEL = "claude-sonnet-4-6"
tools = [get_next_ticket]
messages = [{"role": "user", "content": "Begin by fetching the first ticket."}]

runner = client.beta.messages.tool_runner(
    model=MODEL,
    max_tokens=4096,
    tools=tools,
    messages=messages,
)
```